Starting a new C# project against the Claude API raises an early question: which import gives access to the client? In the official Anthropic SDK for C#, the client class and the top-level options sit together in the shortest namespace of all, the one with no suffix after the company name. Importing `Anthropic` therefore covers both, and the class that becomes available is `AnthropicClient`.

```csharp
using Anthropic;

class ChatService
{
    private readonly AnthropicClient _client;

    public ChatService(AnthropicClient client) => _client = client;
}
```